**An OAuth flow that starts but doesn't finish**

Sign-in to an MCP connector in Claude can begin and then break partway. Six problems account for most such cases. The registered server URL may redirect to another host, the token endpoint may respond too slowly, token refresh may fail, the authorization server may lack PKCE support, or either the token audience or the issuer may not match what is expected. These are the most common causes of the message "Authorization with the MCP server failed."